An office manager used to let Claude finish filing tasks in Cowork without confirming every step. Now she is asked for approval again, and her administrator wants to know which option was switched off.

Cowork has two distinct modes that fit her description. "Act without asking" lets members have Claude act without asking for approval. The "Auto" permission mode lets Claude approve its own actions after a safety check. Each can be enabled or disabled for an organization.

The Claude Compliance API records the first as `org_cowork_act_without_asking_mode_enabled` and `org_cowork_act_without_asking_mode_disabled`, and the second as `org_cowork_auto_mode_enabled` and `org_cowork_auto_mode_disabled`. The administrator passes the names to `activity_types[]`:

```http
GET /v1/compliance/activities?activity_types[]=org_cowork_auto_mode_disabled
```

Checking both disabled types shows which mode members lost.